Claude cannot approve its own work when the pipeline enforces the verdict of an automated gate, which comes back as either a hard pass or a halt. That gate operates alongside thousands of automated tests and approval gates covering each code change, while accountability for every production change remains with people. Anthropic described this discipline on November 9, 2026 as the way code ships at JPMorganChase, where Claude Code is in use.